Before a release, a QA tester at a sales-software company has to write a checklist covering every place inside Zoom where a Zoom App might show up. He doesn't want to forget a surface.

The partner-built Zoom plugin in Anthropic's knowledge-work-plugins repository includes a Zoom Apps SDK reference that lists eight running contexts, the values that tell an app where in the Zoom client it is loaded:

- `inMeeting`: the meeting sidebar
- `inMainClient`: the main client panel
- `inWebinar`: the webinar sidebar
- `inImmersive`: Layers full-screen
- `inCamera`: camera mode
- `inCollaborate`: Collaborate mode, a shared state context
- `inPhone`: Zoom Phone, the phone call app surface
- `inChat`: the Team Chat sidebar

The app learns which of these applies from the `runningContext` property that `zoomSdk.config()` returns, so the tester can build one checklist row for each value.